**A skipped result or a leading comment fails the request**

Claude's response holds three `tool_use` blocks, and the application returns results for two. In another case all three results are present, but the user message opens with "Here are the results." The Claude API rejects both. Every call needs its own `tool_result`, and text may not come ahead of those blocks. The error for either mistake includes `tool_use ids were found without tool_result blocks immediately after`.